Reply.io MCP for Claude, a plugin in the Claude marketplace, handles contact and inbox work in a connected Reply.io account. Through Claude, users can add and update contacts and companies, enroll them in outreach sequences, and mark them as replied or opted out. They can also read inbox threads and reply to them.